**A change alert fires every night although nothing changed**

A DevOps contractor, Rafael, has a nightly job that re-sends his collector's `authorization` header to the Claude API from a secret store. A second job posts an alert whenever the export's modification time moves, and it now fires every morning.

This is expected behavior for a telemetry destination, the beta Claude API object that registers an OpenTelemetry endpoint along with the request headers sent on every delivery. An update that sets a header value always changes the destination's `updated_at`, even when the value is the same as before.

Rafael can't compare old and new values through the API, because header values are write-only and reads show only `header_names`. To quiet the alert, his job can track rotations on its own side and send the header only when the secret has actually changed.